Legacy ZDR, a legacy zero data retention arrangement, doesn't give access to Claude Fable 5.2 unless Anthropic expressly authorizes it, because the model requires 30-day data retention. An organization or workspace running Claude Opus 5.5 under Legacy ZDR should enable 30-day retention for a workspace, or contact its Anthropic account team, before switching. Without one of those steps, every Claude API request to Claude Fable 5.2 returns a 400 `invalid_request_error`.